A language-learning app's infrastructure is synced to its cluster by Argo CD, and the developer would rather not type commands against it by hand. A troubleshooting fix now says to repeat the initialization step for the connection that its lesson-authoring assistant uses.

Running setup again for a Claude Enterprise MCP tunnel on Argo CD takes a setting change and a sync:

1. Set `setup.skip: false`.
2. Start a full sync. If a sync has already failed, start it the way the fix for an Argo CD sync failing at setup describes.
3. If you use your own certificate authority (CA), set `setup.skip` back to `true`.

This team brings its own CA, so the third step applies. The `mcp-tunnel` Secret must be kept, because it can hold a CA already on the tunnel. A research preview tunnel has to be on release 3.0.0 or later.